**Piece-by-piece output from Foundry in async Python**

Olu is prototyping a storytelling feature for a tabletop game app. His Python code already runs under `asyncio` and talks to Claude through Foundry, yet each passage appears in one lump. He has been faking a typewriter effect by slicing the finished string.

Asynchronous streaming, which delivers the text in pieces, replaces that trick. In the Anthropic Python SDK, the `AsyncAnthropicFoundry` client opens `client.messages.stream` with `async with`, and Olu reads `stream.text_stream` with `async for`:

```python
from anthropic import AsyncAnthropicFoundry

async def main():
    client = AsyncAnthropicFoundry(
        api_key="...",
        resource="my-resource",
    )

    async with client.messages.stream(
        model="claude-sonnet-5-6",
        max_tokens=1024,
        messages=[{"role": "user", "content": "Write a haiku about programming"}],
    ) as stream:
        async for text in stream.text_stream:
            print(text, end="", flush=True)

import asyncio
asyncio.run(main())
```

The synchronous `AnthropicFoundry` client uses plain `with` and `for` for streaming, while this client puts `async` before both keywords.